**Should I raise my search tool's page size?**

*Q:* My log-search tool returns small pages, and on big investigations Claude pages through them again and again. Is bigger better?

*A:* For a heavy task in a Claude API agent, it can be. Bigger pages return more per call, and so do tools that accept several IDs at once, so the task finishes in fewer calls, each of which pays its own time to first token. The tradeoff is that larger results mean more input tokens and faster context growth. Weigh those against the calls you save when you pick the page size, and test the change on your eval.